**What JSON should I send to start a Claude Managed Agents session on Claude Platform on AWS or on Google Cloud (Anthropic managed)?**

Anthropic's examples for the beta Create Session endpoint use one body on both platforms, with four fields:

```json
{
  "agent": "agent_011CZkYpogX7uDKUyvBTophP",
  "environment_id": "env_011CZkZ9X2dpNyB7HsEFoRfW",
  "initial_events": [
    {
      "content": [
        {
          "text": "Where is my order #1234?",
          "type": "text"
        }
      ],
      "type": "user.message"
    }
  ],
  "title": "Order #1234 inquiry"
}
```

Here `agent` is an agent ID string, which pins the agent's latest version for the session. `environment_id` identifies the environment that defines the session's container configuration. `initial_events` carries a first user message, and `title` labels the session. Swap in your own agent and environment IDs before sending the request.